Space can run out at either end of a Claude summarization call made through on-demand compaction (beta header `compact-2026-09-04`). If the output is truncated, raise the limit, which covers any thinking as well as the summary; Claude Opus 5.6 writes long summaries and needs at least 16,000 tokens. That case stops with `"max_tokens"`, named after the parameter to increase. If the summarization prompt doesn't fit, trim the custom `instructions` or send fewer messages. The `stop_reason` for that case is `"model_context_window_exceeded"`.